**What's the safest way to attach a screenshot or a document to a user message if our self-hosted Claude Managed Agents server sits behind a model gateway?**

Send the content itself instead of a link. Use a `base64` source for the screenshot. For the document, use either a `base64` source or a `text` source.

A `url` source won't work in your setup. On a self-hosted Claude Managed Agents server, an image or document given by `url` in a user message loads only when the server calls the Claude API with no model gateway in between. In every other configuration, including yours, the model gets just the URL and never sees the picture or the file behind it.